**Bring your own client: the setting that reveals the OAuth fields**

**Bring your own client** is a choice in the **OAuth** menu of a remote managed MCP server, which an administrator adds for Claude Desktop on the **Connectors** page of the Enterprise Admin Console. Selecting it displays the OAuth fields, among them **Client ID**, **Client secret**, **Authorization server**, **Scope** and **Tenant ID**. Under any other menu choice these fields stay hidden. **Client ID** holds the ID of the OAuth client that the administrator registered at the server's identity provider, the OAuth service that the server's vendor runs.